Before approving an automated upgrade of her team's SAPUI5 app, a software architect asks which parts of the project it will touch. The tool under review is UI5 Modernization, a plugin on the claude.com marketplace for SAPUI5 and OpenUI5 applications. According to its listing, the five-phase workflow covers these areas:

- test infrastructure
- manifest and component configuration
- module system globals
- deprecated API replacements
- CSP compliance

The workflow therefore reaches tests and configuration as well as application code. Its target is manifest version 2.0.0 with a minimum framework version of 1.136.0. The architect can have a developer run `/modernize-ui5-app` to launch all five phases, then review the changes one phase at a time, since the plugin commits each phase separately.